Marisol's script looks up her company's bucket for Claude inference data and compares `status` directly with a string. The comparison never matches, and a second check that treats a version value as a number misbehaves too.

The shapes in the response explain both. The Claude API's beta Get External Storage endpoint, `GET /v1/organizations/external_storage/{external_storage_id}`, returns a `BetaExternalStorage` object for a bucket in the organization's own cloud account. Three of the fields in the documented example look like this:

```json
{
  "setup_template_version": "2",
  "status": {
    "type": "pending_configuration"
  },
  "user_profile_id": "uprof_01SDCCSbTxrXDpWc1phhtcfK"
}
```

In that example, `status` is an object, so her script should read `status.type`, shown as `pending_configuration`. `setup_template_version` is the string `"2"`, in quotes, and should be parsed as a string. `user_profile_id` is shown as `uprof_01SDCCSbTxrXDpWc1phhtcfK`.